Raw Recording and Raw Streaming are the two ways to reach raw data in the Zoom Meeting SDK, as the Zoom plugin's Windows raw video capture guide describes them. Raw Recording draws on local recording permission and captures data with a "recording" consent dialog. Raw Streaming draws on live streaming permission and captures data with a "streaming" consent dialog. Both methods give the same raw data access: video in YUV420 and audio in PCM.